On a machine running an older build, an endpoint engineer named Farid enters a service-account key path for Google Cloud's Agent Platform (formerly Vertex AI) and clicks **Test connection**. He gets this result and starts to suspect the key:

```
Vertex auth cannot be probed from the main process.
```

The message is not a verdict on the key. In earlier releases of Claude Desktop on 3P, the **Test connection** button for the **Vertex AI** provider sends no test request with any credential kind, and the result reads as above. In the current release, the button sends a test request only for **Cloud vendor profile**.

To check the connection, Farid clicks **Apply Changes**, then **Save & Restart** (or **Relaunch now** if the changes are already saved), and sends a message. A reply from Claude confirms the connection.